**A scripted run shows no banner row**

Ravi maintains a nightly script that calls Claude Code with `-p` and saves the plain-text answer to a file. He has seen short warning rows about bad permission rules in interactive sessions and wonders where they go in his script.

In non-interactive mode with text output, Claude Code prints permission rule warnings on stderr, in their longer form. For a rule with an unrecognized tool name, the line reads:

```text
Permission deny rule "Bsh" matches no known tool — check for typos.
```

Ravi therefore needs to read the run's stderr as well as its answer, and correct the name, here `Bash` in place of `Bsh`. The stderr behavior depends on text output: with `--output-format json` or `stream-json`, or in a background session, Claude Code writes this warning to the debug log instead, which `--debug` captures at `~/.claude/debug/<session-id>.txt`.